**Decision guide: applying the HIPAA configuration to Claude Code and Cowork**

On a Claude Enterprise plan with HIPAA enabled, every feature is either covered by the Business Associate Agreement (BAA), available but not covered, or disabled. Protected health information (PHI) should go only through covered features, and administrators need to configure the workspace with those categories in mind. Enabling HIPAA doesn't by itself bring Claude Code or Cowork under the BAA. For that, the Primary Owner applies a further HIPAA configuration to two local modes:

- **Claude Code (local mode):** Claude Code in the terminal and in the Code tab of Claude Desktop.
- **Cowork (local mode):** Cowork in Claude Desktop.

This configuration is currently available only to organizations with an Anthropic account team.

| | Before the configuration | After the configuration |
|---|---|---|
| Cowork | Available but not covered | Local mode is covered |
| Claude Code | Covered only with zero data retention (ZDR) enabled; otherwise available but not covered | Local mode is covered |

**If staff will use PHI in Cowork,** the configuration is necessary, since Cowork is not covered without it.

**If staff will use PHI in Claude Code,** there are two routes. ZDR gives coverage before the configuration is applied, but it is available on qualified accounts only. The configuration covers local mode.

**If teams depend on cloud features,** weigh the cost first. After the configuration, cloud features such as Claude Code cloud sessions, Claude Code Remote Control, and Cowork in the cloud aren't available, and the Primary Owner can't remove the configuration.

**While the decision is pending,** keep PHI out of any product that isn't covered.